**A skill that pulls in a Python library**

Dmitri, a data analyst, built a plugin whose script runs `pip install` to fetch a charting library. His company has Verified status, and the Claude plugin directory's scan refuses the new plugin with **Installs code in a way the directory can’t check**. The same happens for `uvx` in a hook, a skill's `` !`…` `` line, or a script.

The fix is a lockfile made with `uv`. In the root of the plugin folder he runs:

```bash
uv init --bare
uv add <package>==1.2.3
```

He commits `pyproject.toml` and `uv.lock`, drops the `pip install` line, and starts his own script with the directory's `uv run` options in their set order:

```bash
uv run --directory ${CLAUDE_PLUGIN_ROOT} --project ${CLAUDE_PLUGIN_ROOT} --frozen --isolated --no-dev --no-build --no-config --no-python-downloads ${CLAUDE_PLUGIN_ROOT}/chart.py
```

Claude Code sets `${CLAUDE_PLUGIN_ROOT}` to the plugin's installation directory.